A sprint-planning session for an HR onboarding chatbot stalls on an epic titled "employers pay for their own Claude usage: setup." Nobody can say what its subtasks are.

The epic describes preparing an app for Linked billing, a beta Claude API feature that lets customers pay through their own Claude organization. The setup is done once in the Claude Console by someone with the Admin role. It leaves the app with four things:

- a client ID, the app's public identifier
- client authentication, which proves that requests to `auth.claude.com` come from the app
- an operator service account, the non-human account that bills linked customers
- a default workspace, where requests made with a customer's own access token run

It also includes one decision: whether the app gets refresh tokens. The team writes five tickets, four for the items and one for the decision.